**Does sharing a Slack channel affect Claude's access in it, or only who can see the channel? Nobody has edited a Bundle.**

It affects access too. Sharing a channel with another workspace changes which Claude Tag Bundles apply there. A Bundle is a named set of access, such as connectors and repositories.

This matters for an audit through the Claude Tag API, which is in beta for Claude Enterprise organizations only. The usual method lists each Bundle's targets, then matches a target's `slch_` ID to a channel, or its `slws_` ID to a workspace and that workspace's channels. For a shared channel, that matching alone may not describe the Bundles in effect. Keep track of which channels are shared, and redo the access check for a channel when it gets shared.